**Q: A slide deck that Claude made has a YouTube video playing inside it. Where does that load from, and can an admin block it? Third-party (3P) Claude Desktop here.**

The video loads straight from the site that hosts it. Claude Desktop v20.3155.1 (2026-12-24) added videos from YouTube, Vimeo, Loom, and Google Drive to artifacts such as slide decks in 3P deployments.

To turn embedded videos off, set `artifactsEmbeddedVideosEnabled` to `false`. Some deployments have them off already. They are off under HIPAA, they are off with `disableNonessentialServices`, and they are off by default in Claude for Government. If a deck's video doesn't appear for your users, check those three conditions along with the setting itself.